**Annotated config: pinned keys for a custom transparency log verifier**

Below is a sample YAML file for a verifier that a team maintains itself for the Access Transparency transparency log (beta). The field names are the team's own invention. The values come from Anthropic's published key fingerprints table.

```yaml
keys:
  - key_hash: "1dff5fe4"
    algorithm: ecdsa_p256_sha256
    fingerprint: "1dff5fe420d49743fe444a04fc17f818eea856699dec2ebbc24df15602c74a58"
    signing_since: 2026-08-17
  - key_hash: "acf4766b"
    algorithm: ml_dsa_65
    fingerprint: "acf4766bb0f726acbfadbd97c1234eaafdc2ff8442dbc7e56f4b8ac8528d336a"
    signing_since: 2027-02-05
    required_from: 2027-02-12
```

**First entry.** This ECDSA key is the log's current signing key for checkpoints, the signed notes that commit to all entries. Its key hash picks it out on a signature line, and its fingerprint is a SHA-256 value.

**Second entry.** The ML-DSA-65 key supplements the first and does not displace it: from 2027-02-05 both sign. The `log_keys` array of `GET /v1/compliance/transparency_log/keys` includes it only after it starts signing, so the fingerprint can be pinned from the table before the endpoint shows the key.

**Two dates on one key.** This verifier supports ML-DSA-65, so it requires that signature too. Before February 12, 2027, however, it accepts a checkpoint that lacks one. The week between `signing_since` and `required_from` expresses that allowance.

**A future entry.** If a new key replaces the ECDSA key, its fingerprint and switch date go into this file before the switch date. On that one date Anthropic begins signing with the new key, publishes the `axt-verify` tool release that carries it, and reissues the latest checkpoint of every organization under it. Logs that have not grown are reissued as well, so the entry matters even in a period with no events.